**What does `deletion_protection` on the Claude Tag channel resource guard against, exactly?**

It guards against the three actions that destroy `anthropic_beta_claude_tag_slack_channel`: running `terraform destroy`, deleting the resource block, and changing the `slack` argument, which holds Slack's own workspace and channel IDs. As long as `deletion_protection` is `true`, the plan for any of them fails. That matters because destroying the resource removes the channel from Claude Tag, sessions and memory included, with no undo.

Protection is on by default, and that default covers a channel that you import as well. It does not block a `removed` block or `terraform state rm`, both of which keep the channel. The Claude Tag API behind the provider is in beta and limited to Claude Enterprise organizations.